Last month included a two-day outage and a public holiday at Daniel's booking service, and one tracking event was double-counted for a while. He worries that readers will take the month-over-month comparison at face value.

The metrics-review skill, found in the Product Management plugin of Anthropic's GitHub repository anthropics/knowledge-work-plugins, ends its review with a part called Context and Caveats. It records three kinds of note: known data quality issues; events that affect comparability, such as outages, holidays and launches; and metrics that should be tracked but are not yet.

Daniel's double-counted event is a data quality issue. The outage and the holiday are events that affect comparability. If he has no measure of failed bookings and should have one, that belongs in the third category. Claude asks about known events while gathering data, which is Daniel's chance to mention the outage and holiday.